**Briefing: The Two Safety Parts of Protocol Section 8**

*Subject:* the Step 4 subskill, "Clinical Protocol Operations and Statistics," of the clinical-trial-protocol skill in Anthropic's healthcare plugin (GitHub repository anthropics/healthcare).

*What Step 4 asks for.* Step 4 generates Sections 8 to 11 of a clinical study protocol. Within Section 8, two parts deal with safety. Section 8.2, Safety and Other Assessments, has a target of about 200 lines. Section 8.3, Adverse Events and Serious Adverse Events, has a target of about 300 lines.

*What Section 8.2 contains.* Claude is told to describe laboratory tests, imaging, physical examinations, vital signs, disease-specific assessments and quality control for all assessments. Two further topics, the electrocardiogram and cardiac assessments, are conditional and are written only if required.

*What Section 8.3 contains.* The instruction here carries a warning label: "CRITICAL: Generate ALL subsections 8.3.1-8.3.9 with complete regulatory definitions." The subsections include the definition of an adverse event (8.3.1), the definition of a serious adverse event (8.3.2), classification (8.3.3) and the time period and frequency of assessment (8.3.4).

*One definition to check.* Expectedness, part of classification, depends on reference documents. An adverse event is expected when the Investigator's Brochure, device labeling/IFU, Protocol Section 3.3 or FDA-approved labeling lists it. It is unexpected when it is absent from those documents, and also when it is listed but occurs with greater severity, with greater frequency or in a different body system. An event that is unexpected, related to the intervention and serious is a Suspected Unexpected Serious Adverse Reaction (SUSAR), which requires expedited FDA/IRB reporting.

*Status of the output.* According to the skill's README, generated protocols do not substitute for professional biostatistician review, FDA Pre-Submission meetings or legal review.